Aisha administers Claude for Government for a city parks department and wonders how the service will know that a groundskeeping supervisor signing in for the first time belongs to her department's deployment.

Claude for Government works this out from the domain of the person's email address, which determines the tenant they belong to. For that reason, nobody else can sign in until the tenant has at least one verified domain registered. The Domains step of the tenant setup wizard is where Aisha deals with this requirement.

If Anthropic has already verified the domain her staff use, she has nothing to do there and can go directly to the next step. If she needs to add another domain, she should read the warning in the Domains instructions first, so that she can still sign in herself.